A developer at a property management firm books an evening to move the company's Claude Enterprise MCP tunnel to a new certificate authority (CA). She wants a checklist so that she doesn't get stuck halfway for lack of access.

All of the CA replacement procedures share four prerequisites:

- A terminal that has OpenSSL 3 and can reach each install of the tunnel.
- For `helm upgrade`, the chart version and digest from her records, or a recovered digest.
- An Owner, meaning someone with the Owner or Primary Owner role.
- Space for one more CA under the tunnel's limit of two.

The Owner's part happens in claude.ai: they open the tunnel's page from **Organization settings > Tunnels** (https://claude.ai/admin-settings/tunnels), where the **Certificates** list shows whether there is room. She should confirm that an Owner is available that evening.